A buyer who receives a finding against a supplier should know whether that cause ranked first and what it competed with. In Anthropic's claude-for-manufacturing plugin, the rank is a required boolean, `is_leading_candidate`, and the rival causes with their standing form a required list, `competing_candidates`. The originating nonconformance report must be cited in `ncr_ref`, along with `site` and the integer `contract_version`. A reference to the 8D, where drafted, goes in the nullable `capa_ref`, whose behavior is "Degrades" instead of required. All of these sit in the determination block of the supplier-caused flag contract.